Forty replies deep into a Slack thread with Claude, data scientist Noor has to pass the work to her colleague Marta. The thread is full of dead ends and reversed ideas, and Noor doesn't want Marta to read all of it just to learn where things stand.

Claude Tag can write a handoff summary, a single message describing the state of the work. After inviting Marta to the channel (or sharing the thread link, if the channel is public), Noor asks in the thread itself:

```text
@Claude summarize this thread for Marta: what's been tried, what's decided, and what's still open.
```

Marta gets the state of the work in one message, with the full history above it whenever she needs the detail. She can then continue by replying in the same thread.